Ingrid codes from a remote field station on a slow link and an older Linux laptop with little memory. She wants to know whether newer Claude Code builds are lighter to download and run.

Claude Code 2.1.243 improved both. The binary for the native install and for auto-updates is now compressed with zstd, a compression format. On Linux x64 the download is about 75 MB instead of 340 MB.

The release also cut memory use in native builds. Code is now loaded on demand instead of keeping the whole bundle resident in memory, which saves roughly 40–70 MB per session. Both gains apply to native builds, so Ingrid gets them by using the native install, and the 75 MB figure is the one given for Linux x64.